Knowing the activity type is only part of handling attestation events safely. A handler may accept `org_security_control_attestation_updated` from the Compliance API Activity Feed and still discard an activity because its validator expects `action` to be `attested` and finds something else. The same can happen with a `control` name or a `status` outside the validator's list. Anthropic's guidance for integrations that ingest the full feed covers this case: unrecognized field values in Security posture activities should pass through the handler along with unrecognized types.